**`/v1/agents`, `/v1/sessions`, `/v1/environments`: data-handling status**

These three Claude API endpoints are the ones covered by the data-handling status of Claude Managed Agents (beta). On HIPAA, the status is "not eligible," and it extends to every Managed Agents sub-feature, memory stores in self-hosted sandboxes among them. On zero data retention (ZDR), the same endpoints are not eligible either, apart from self-hosted Managed Agents under Legacy ZDR.